`allowed_hosts` and `allowed_domains` work as a pair for a Claude Managed Agents job that needs `web_search` or `web_fetch`. The first belongs to the environment's `networking` block under the `limited` policy, and any site listed there is also open to the sandbox. The second belongs to the tool's `configs` entry in the agent toolset. The needed sites go in both. Setting `blocked_domains`, on the same `configs` entry, is the option for shutting some sites out.